Cell type, Dilution and Min/Max Diameter are treated as data-processing fields when a cell counter's output is converted to the Allotrope Simple Model (ASM). Their ASM names are `cell_type_processing_method`, `cell_density_dilution_factor` and `minimum/maximum_cell_diameter_setting`. The averages carry no such label: `average_total_cell_circularity` holds Average circularity, `average_live_cell_diameter` holds Average viable diameter (μm), and `average_total_cell_diameter` holds Average diameter (μm). This is how the field classification guide in the Bio-Research plugin's instrument-data-to-allotrope skill maps the Vi-CELL BLU.